Wen builds a chat widget for a language school, where Claude's answers appear piece by piece as they are generated. Her project uses the Anthropic TypeScript SDK at version 0.5.7, and she has written her own type casts around the arguments of those calls to keep the TypeScript compiler quiet.

Before adding more casts, she should upgrade the SDK. Delivering a reply in pieces is called streaming, and the arguments of such a request are the streaming params. Version 0.6.0 of anthropic-sdk-typescript, released on 2023-08-12, improved the types of the streaming params. The next release, 0.6.1 on 2023-08-23, touched the same types again and removed a footgun (an easy way to make a mistake) with streaming params. After moving to 0.6.1 or later she has both changes, and she can recompile to see which casts are still needed.